**`400` versus `404` for IDs in the Claude Tag API**

The Claude Tag API, in beta for Claude Enterprise organizations, returns `400` for an `id` that isn't a valid identifier of its kind. An `id` that is valid can still produce `404`:

* A channel or workspace ID does so when it matches none of the organization's channels or workspaces.
* A Bundle credential or domain entry ID does so when the Bundle named in the path doesn't hold that credential or entry.